A spreadsheet-friendly file of organization events can be downloaded straight from claude.ai, provided you are an owner or primary owner. Open **Organization settings**, go to Data and privacy, and use the audit log export. Expect limits: it reaches back only over a capped window, delivers nothing but a CSV download, and gives no access to the content of chats, files, or projects. The Compliance API is a separate feature from this export.